# How Claude Code identifies a subagent

A custom subagent in Claude Code is a Markdown file whose YAML frontmatter, between `---` markers, holds the configuration and whose body is the system prompt. Of all the frontmatter fields, just two are mandatory: `name` and `description`.

```markdown
---
name: code-reviewer
description: Reviews code for quality and best practices
color: green
---

You are a code reviewer.
```

**`name`** is the subagent's unique identifier, up to 256 characters long. It is independent of the filename, so a file can be called one thing while its `name` says `reviewer-v2`. Hooks see this value as `agent_type`. A colon is not allowed, because `:` belongs to plugin-scoped identifiers such as `my-plugin:reviewer`.

**`description`** tells Claude when it should delegate to the subagent. Claude reads it to decide which tasks to hand over.

**`color`** is optional and sets how the subagent is displayed in the task list and the transcript. Eight values are accepted: `red`, `blue`, `green`, `yellow`, `purple`, `orange`, `pink` and `cyan`.

Not every file in an `agents` directory becomes a subagent. In a project, user or managed `agents` directory, or in one under a directory added with `--add-dir`, Claude Code regards two kinds of file as documentation and skips them. The first is a file whose frontmatter has no `name`, which lets notes sit beside the agent definitions. The second is a file whose opening `---` is anywhere other than the first line; Claude Code reads it as having no frontmatter at all. A title or comment placed above the opening marker is therefore enough to turn an intended subagent into a skipped file.